**Q: Hookify's `require-tests-run` example: one condition, checks the transcript for missing test commands. Correct?**

Correct. This example rule from the hookify plugin in Anthropic's claude-plugins-official repository has exactly one entry in its `conditions` list:

```yaml
conditions:
  - field: transcript
    operator: not_contains
    pattern: npm test|pytest|cargo test
```

The `field` names what gets examined, here the transcript. The `not_contains` operator makes the condition about absence rather than presence, and the `pattern` lists three test commands separated by `|`. Taken together, the rule is meant to trigger when none of `npm test`, `pytest` or `cargo test` shows up in the transcript. Those three are the only commands that the pattern names.